One hour is the shortest expiry a Claude Files API upload can carry, and 90 days is the longest; in seconds those limits are 3,600 and 7,776,000. The clock starts at upload, only whole seconds are allowed, and there is no way to revise the choice later. An expiry should not be treated as a guarantee that the file is deleted. PHP code on Anthropic SDK 0.43.0 or later, sending no beta header, supplies the number through `expiresInSeconds` on `$client->files->upload()`.

```php
use Anthropic\Core\FileParam;

$file = $client->files->upload(
    file: FileParam::fromResource(fopen('handbook.txt', 'r'), contentType: 'text/plain'),
    expiresInSeconds: 7776000,
);
```